An engineer maintains a coding agent that reaches Claude Fable 5.1 through Microsoft Foundry (hosted on Anthropic). After each finished refactoring step, he would like the agent to fold its long working history into a summary and continue from there.

The matching feature is on-demand compaction, in which the application sends `"compaction": {"type": "summarize"}` and receives a signed `compaction` block in place of a reply. Both that request and later ones carrying the block need the `compact-2026-09-04` beta header.

Foundry hosted on Anthropic offers it in beta through the Messages API for Claude Fable 5.2, Mythos 5.2, Fable 5.1, Mythos 5.1, Fable 5, Mythos 5, Opus 5.6, Opus 5.5, Opus 5, Opus 4.8, Opus 4.7, Opus 4.6, Sonnet 5.6, Sonnet 5.5, Sonnet 5, Sonnet 4.6 and Haiku 5.5. His model is among them. The agent should send its usual system prompt and tools with the summarizing request.